**Keeping OAuth tokens out of a Managed Agents agent definition**

An agent in Claude Managed Agents (beta) is created once and reused by ID, and its MCP server entry carries no authentication:

```java
BetaManagedAgentsUrlMcpServerParams.builder()
    .name("github")
    .url("https://api.githubcopilot.com/mcp/")
    .build();
```

The secret lives in a separate object that the session brings along, called a vault. A Java program makes the vault, stores a credential for the MCP server's URL inside it, and then names it on `SessionCreateParams.builder()` with `.addVaultId(vault.id())`.